**Q: I'm new to Zoom integrations and I'm working with the Zoom plugin for Claude. I have audio that's already saved somewhere and I want text out of it. Which Zoom piece is meant for that?**

Use Zoom AI Services Scribe. The partner-built Zoom plugin for Claude, in the GitHub repository anthropics/knowledge-work-plugins, has a use case called Scribe Transcription Pipeline that sets two conditions for choosing it. First, the input is already a file or a storage object. Second, the output you want is a transcript JSON payload or transcript files. Your saved audio meets the first condition, so if a JSON transcript or transcript files are what you need back, Scribe is the fit the plugin recommends.